To see which identity Google recorded for Claude's bucket request, expect one of two forms. One is the service account that Claude acts as. The other is the federated identity, shown with the full subject of the agent (Claude's identity in one Slack channel), which starts with `wimse://identity.anthropic.com/org/<your organization ID>/agent/`. For a Google Cloud identity connection in Claude Tag, this caller information is in the Cloud Storage entry of the Data Access audit logs, which you need to turn on before the request.